Allowing `example.com` on port 443, for the methods `GET`, `HEAD` and `OPTIONS` and the path pattern `^/docs(/|$)`, is what the example entry in a Claude Tag Bundle's host list expresses. The entry's `action` type is `allow`, its `condition` is null and its `read_only` field is false. Such an entry is a Bundle Domain, and this one comes from the example response of the Claude API's beta List Bundle Domains endpoint.